Delete Service Account Workspace Member (`DELETE /v1/organizations/workspaces/{workspace_id}/service_accounts/{service_account_id}`) has one endpoint-listed error code, `sandbox_egress_restricted`, which arrives with HTTP status 403. The code is found in the response body as the value of `error.details.error_code`. Like any Claude API method, this beta organization endpoint can also return the general HTTP errors, so `sandbox_egress_restricted` is not its only possible failure.